A `400` on the second or later page of a Claude Tag API list can come from altering the query between requests. In this beta API for Claude Enterprise organizations, the cursor is what changes from page to page, and the remaining query parameters are kept the same. One change that triggers the `400` is switching between stored and inherited values mid-list, the choice made with `include_inherited`.